Regression to the mean can account for a hillclimb (iterative tuning of a Claude API prompt against an eval) that gains on train cases while the held-out set stays flat. It arises when the train slice was picked from the cases with the lowest baseline scores. Such cases "improve" on a re-run by chance alone, so the train number rises without any real progress. On seeing this pattern, look at how the split was made; it should have been drawn at random, never by score.